`user.message` can serve as a request to end part of the primary thread's work in Claude Managed Agents with async tools (beta). The agent is able to list that thread's open scripts and end one, after which the server closes that script's open calls. Because this is a request, the agent might not carry it out. When a script must end, send `user.interrupt`, which ends every open script of the threads it reaches.